Support tickets reach Omar from customers of his analytics product. They say that the panel in Claude opens, the chart area doesn't show the dashboard, and no error explains why. His connector is listed in the Connectors Directory, and its MCP App shows the dashboard website in an `<iframe>`.

This is how a blocked embedded site looks. When Claude blocks a site's origin for a directory connector, the view (one rendered instance of the app's UI in Claude) opens, the `<iframe>` doesn't show the site, and Claude shows no message. Blocking happens under a Community listing, or under a Verified listing that doesn't allow the origin.

Omar should show a fallback in the view. His view's script can read `app.getHostCapabilities()?.sandbox?.csp?.frameDomains` after `app.connect()` resolves, then show the fallback when the list is empty or doesn't cover the dashboard's origin.